To give one Claude API request its own time limit in the Anthropic C# SDK, modify the options for just that call. Here `client` is an `AnthropicClient` and `parameters` is the `MessageCreateParams` for the request:

```csharp
var message = await client
    .WithOptions(options => options with { Timeout = TimeSpan.FromSeconds(42) })
    .Messages.Create(parameters);
```

To give a whole client the same limit, assign it when the client is built:

```csharp
AnthropicClient client = new() { Timeout = TimeSpan.FromSeconds(42) };
```

In either place the value is a `TimeSpan`, and the option is named `Timeout`.